The session-level `requires_action` report wins over `budget_reached` in a budgeted multiagent Claude Managed Agents session. If one thread has a pending tool ask (`requires_action`) while another has paused at the spend cap (`budget_reached`), the session shows `requires_action`. The client answers the ask as usual. Settle events, which resolve work already in progress and include `user.tool_confirmation` and `user.custom_tool_result`, are not blocked at the cap.